**Which frontmatter key holds a deployment's opening message?**

*I'm writing `deployments/nightly.md` for Managed Agents and hunting for the field that carries the kickoff text.*

In an `ant apply` deployment file, that text goes below the frontmatter. The Markdown body is the message that starts each run, and the frontmatter is the deployment create body. This sketch shows only the two reference fields:

```markdown
---
agent: ../agents/summarizer.md
environment_id: ../environments/cloud.yaml
---

Summarize the pull requests that were merged today.
```

Those paths are relative to the deployment file, and `ant apply` fills in the IDs. An agent file has the same layout, but its body is the system prompt. Apply deployments with `ant` 2.18.0 or later, as earlier versions can refuse some of them.